**What decides how fast an organization can call the Claude API**

Two organizations can send the same traffic to the Claude API and run into different rate limits. The limit depends on each organization's usage tier, and every tier has different spend and rate limits. A developer who wants to know why requests are capped at a certain rate should therefore start by finding out which usage tier the organization is in.